The website-research reference in the smb-onboard skill of Anthropic's Small Business plugin instructs Claude: "Do not infer anything the site doesn't actually say." It illustrates the line with two cases. Concluding "Looks premium" from a photo is a guess, whereas "prices start at USD 200" printed on a pricing page is a fact. Claude is to keep guesses and facts separate in what it shows back to the owner, and to say when something is inferred rather than read.